Every time a colleague edits where Claude trace data gets sent, the on-call engineer at a parking-reservation app opens the app and asks it throwaway questions, hoping something shows up on the other end.

Claude Platform's telemetry destinations API includes a request meant for checking: alongside create, list, update and delete, there is a test request. A telemetry destination is what gets added to set up OpenTelemetry API tracing. The engineer can make the test request a step that follows each update.

The reference at `https://platform.claude.com/docs/en/api/beta/organization/telemetry_destinations.md`, which sits under the beta part of the API docs, covers requests for the destinations themselves and for their workspaces. It also lists every request field and the response fields, so the test call can be written from it exactly.